Two developers at a car dealership group run the same script to list teams, one for a regional subsidiary and one for head office. Their results differ, and each suspects a bug in the other's copy.

Their keys explain the difference. In Claude Enterprise (claude.ai), these teams are groups, and no single organization owns a group: groups belong to the parent organization and every organization under it. What `GET /v1/organizations/rbac_groups` returns depends on how far the Admin API key reaches.

The regional developer's key is for one organization. Such a key can hold the group scopes, `read:rbac_groups` and `write:rbac_groups`, and it reaches the groups available to that organization. Head office uses a key that works across all organizations, which reaches every group. For a complete list, the cross-organization key is the one to use.